The hiring-review skill in Anthropic's employment-legal plugin (anthropics/claude-for-legal) includes a check for required offer-letter or onboarding notices. According to the skill, some jurisdictions require specific notices at the time of offer or hire, with notices under wage-notice statutes and sick-leave notices given as examples. Claude is told to research what the jurisdiction currently requires and whether a template for the notice exists.